A university lab's script for summarizing research notes runs well on a graduate student's home connection. On the campus network, the same script stops with a Claude API connection error. The student, Tomás, keeps rereading his code for a typo.

The code is probably the wrong suspect. This error usually points to something on the user's end, possibly the firewall, the network, or a VPN. The troubleshooting step that fits is to check whether any firewall rules or network restrictions are blocking the connection to the Claude API endpoint, which is the address the script sends its requests to. Tomás can ask the campus IT staff to look for such a rule, and he can look at the firewall on his own machine. If a block turns up, the firewall or network settings need to be configured to allow the connection.